`stop_reason: end_turn` in Claude Managed Agents covers two cases: a turn that finished on its own and a turn that was cut short by `user.interrupt`. No stop reason specific to interruption exists. A drain loop, which reads session events until the turn stops, cannot separate the cases from `stop_reason` alone and must keep track of whether it sent the interrupt.